Scanned maps in a county archive were saved over the years in a mixture of formats, TIFF and BMP among them. A developer building a search tool for the archive wants Claude to describe each map and needs to know which files can be sent untouched.

The Claude Messages API supports four image media types: `image/jpeg`, `image/png`, `image/gif`, and `image/webp`. Scans already stored as JPEG, PNG, GIF, or WebP are ready to go. TIFF and BMP aren't among the four, so the import script should convert those files to a supported format first. A small Python check sorts them:

```python
SUPPORTED = {"image/jpeg", "image/png", "image/gif", "image/webp"}

def needs_conversion(media_type):
    return media_type not in SUPPORTED
```

When a map is sent with the `base64` source type, its media type goes in the `media_type` field of the image block's `source` object.